**Q: Someone on the MCP Discord is great at calming heated threads. How could she become a moderator, and can any Maintainer sponsor her?**

Not every Maintainer can. A Community Moderator handles moderation and Code of Conduct enforcement in the Model Context Protocol community, and under SEP-2148, "MCP Contributor Ladder" (created 2026-01-15, status Final), the sponsor must be a Core Maintainer or Lead Maintainer. The nomination checklist requires that she hold Member status, provide links showing good judgment and composure in community interactions, and have a confirmed understanding of the MCP Code of Conduct and community guidelines. Her sponsor must also attest that she can handle sensitive situations with discretion and fairness. SEP-2148 records the process as accepted and does not reflect later changes.